`/review-contract` is a slash command in Anthropic's Legal Productivity Plugin that reviews a contract against the organization's negotiation playbook, the standard positions configured in `legal.local.md`. It does three things: it flags deviations from the playbook, generates redlines (proposed edits to the contract language) and provides business impact analysis.

```
/review-contract
```